**Q: Two things I can't find for our Claude Team plan: whether our data trains Anthropic's models, and how long it's kept. Where are those answered?**

Both topics have articles in the Commercial Customers collection of the Anthropic Privacy Center (privacy.claude.com), which covers the API, the Console, and the Team and Enterprise plans. For training, read "Is my data used for model training?" and "How do you use personal data in model training?" The first asks whether customer data is used, and the second concerns how personal data is used. For storage, read "How long do you store my organization's data?" A further article on retention is titled "Data retention practices for Covered Models".